To obtain an authorization code from Zoom under PKCE (Proof Key for Code Exchange), an app first hands Zoom a challenge to store. It creates a random secret called the `code_verifier`, hashes it with SHA256 into the `code_challenge`, and passes `code_challenge={HASH}` together with `code_challenge_method=S256` in its authorization request. Zoom keeps the challenge and sends back the code after the user grants authorization. The endpoint for this request, as given in the Zoom plugin's PKCE guide in Anthropic's anthropics/knowledge-work-plugins repository, is `https://zoom.us/oauth/authorize`.